**The description of a custom Claude skill**

The description is the part of a custom skill that tells Claude when to invoke that skill. A custom skill is one that a user creates and uploads to teach Claude a specific workflow. Anthropic's best practice is to write this description clearly and to make it specific. If Claude isn't using a skill, one check is whether the description clearly explains when the skill should be used.